The maker of a meeting-notes product has decided to offer its business customers an option in which their data isn't retained. Its backend calls Claude on Claude Platform on AWS, and the lead developer is searching the SDK for a setting to switch on.

The offering is called zero data retention (ZDR) for end customers, and on Claude Platform on AWS the step to take is an agreement. The company accepts the **Platform Zero Data Retention terms** in the Verification Portal. The same step applies on Claude Models on Google Cloud (Anthropic managed), so a team on that platform also accepts those terms in the Verification Portal.

Anyone offering ZDR to end customers should also plan how to separate traffic with their Anthropic account team, and do so before linking any account or project to the organization that holds their user profiles, the records used to attribute requests to end customers.